**We've used ZoomInfo for years alongside our CRM. I assume the Claude plugin only sees ZoomInfo's own database and none of our records. Is that correct?**

Not entirely. The ZoomInfo plugin for Claude includes deep research tools, and those blend ZoomInfo data with the user's own CRM (customer relationship management system), conversation history and other high-value data sources. The plugin's listing in the Claude marketplace presents these deep research tools as going further than the tools for searching companies and contacts, enriching records, finding lookalikes, surfacing buyer intent and recommending contacts. The blending with CRM data and conversation history is attributed specifically to the deep research tools.